An admin on a Claude Enterprise plan who wants to decide which models a team can reach was given a control for it in a Claude changelog entry dated July 1, 2026. In that entry, Anthropic said Enterprise admins could now control model access for their team and could also set a default model. The feature that governs which models and effort levels are available was announced in beta and is called model entitlements.